**Getting a first reply from `claude-opus-5-6` inside a federated pod**

To send a message from Python in a Kubernetes pod and print the answer, the program needs a client, a request and a way to pick out the text. Authentication comes from the Workload Identity Federation variables in the pod spec (token file path, rule ID, organization ID, service account ID and workspace ID), so nothing secret appears in the code.

```python
import anthropic

client = anthropic.Anthropic()
message = client.messages.create(
    model="claude-opus-5-6",
    max_tokens=1024,
    messages=[{"role": "user", "content": "Hello, Claude"}],
)
reply = next(block.text for block in message.content if block.type == "text")
print(reply)
```

The call that picks up those variables is the argument-free `anthropic.Anthropic()`.